PR Steward, the Claude Ship agent that pushes commits to fix failing checks, merge conflicts, and review comments, is designed not to approve or merge GitHub pull requests. To control what merges, use GitHub branch protection to require the approvals you want before anything goes in. PR Steward is in public beta for organizations on Team and Enterprise plans.